**Get Connector Usage (Claude Analytics API)**

Get Connector Usage is an organization Analytics endpoint in the Claude API. It returns usage for each connector on a given day, and the results are delivered with cursor-based pagination. A client calls it with the GET method on the connectors path:

```http
GET /v1/organizations/analytics/connectors
```

The Analytics reference also defines `AnalyticsConnectorActivity`, an object that holds per-connector activity data for a given day.